**Review comments on a response-shape test for a Java service that calls the Claude API**

The test under review uses the Anthropic Java SDK and is meant to fail if the API returns a response with unexpected types:

```java
Message message = client.messages().create(params);
// test passes if no exception was thrown
```

**Comment 1: the test checks less than it claims.** By default the SDK stays silent about a response that does not match the expected type. `AnthropicInvalidDataException` appears only when the mismatched property is accessed directly, and this test accesses none. Ask for the full check explicitly:

```java
Message message = client.messages().create(params).validate();
```

**Comment 2: validation can also be a setting.** For a single call, pass `RequestOptions` from `com.anthropic.core`:

```java
Message message = client
    .messages()
    .create(params, RequestOptions.builder()
        .responseValidation(true)
        .build());
```

If every test in the suite should validate, set the default for all method calls on the shared client:

```java
AnthropicClient client = AnthropicOkHttpClient.builder()
    .fromEnv()
    .responseValidation(true)
    .build();
```

**Comment 3: diagnosing a mismatch needs the raw field.** To see what a property holds on an unvalidated response, read it as a `JsonField`, the SDK's wrapper for a property's raw JSON value:

```java
JsonField<String> id = client.messages().create(params)._id();
Optional<String> text = id.asString();
Optional<MyClass> other = id.asUnknown().map(value -> value.convert(MyClass.class));
```

The `Optional<String>` shows whether the value came as a string, and `asNumber()` and `asBoolean()` cover other types. The last line tries to deserialize a value that is not the documented type into a class that the test defines.